A type checker such as `pyright` or `mypy` is a verification aid in the `anthropic` Python SDK upgrade from 0.x to 1.x. Almost every edit that the Claude API client code needs is mechanical, and the checker flags nearly all of them, on the condition that 1.x is already installed. Since a few required edits can go unflagged, its output is compared against a call-site inventory, the list of places in the code found by searching for affected names.